Before each release of a home-renovation estimator, its solo developer runs `git diff` to work out which agent and environment files changed, then types each path into `ant apply`. Twice she has missed one.

The paths are unnecessary. `ant apply`, the `ant` CLI command (version 1.30.0 or later) that keeps Claude API resources in sync with files, can run with no arguments:

```bash
ant apply
```

This reconciles every file tracked in `claude-lock.json`, the lockfile that records which resource each file created. At a terminal it also lists resource files under the lockfile's directory that aren't tracked yet and offers to add them, so a brand-new agent file gets noticed.

That offer depends on having a terminal. In CI, a bare `ant apply --yes` handles only tracked files and skips a newly added one, so a CI job names the directory: `ant apply --yes .`.